**Q: Someone on our admin team set up a new plugin marketplace for the organization. Does the Claude Compliance API show that anywhere?**

Yes. The Compliance API activity feed, `GET /v1/compliance/activities`, records it as a `marketplace_created` activity, which means that an admin created an organization marketplace. You can filter the feed down to that type:

```
GET /v1/compliance/activities?activity_types[]=marketplace_created
```

Each matching activity names the marketplace in `marketplace_id`, a string holding its tagged ID, and has an `actor` field. Two more fields are optional: an `attestations` array of objects and `default_installation_preference`, the installation preference the marketplace started with. Your code should handle activities in which either one is missing. A page can hold fewer than `limit` activities while `has_more` is `true`, so keep paging until `has_more` is `false`.